**Q: Once vendor-ai-review finds that our vendor is deploying or reselling another company's model, what does it have Claude work out?**

For such a stacked vendor, the vendor-ai-review skill in Anthropic's claude-for-legal repository tells Claude to identify three things:

(a) whose terms govern training on inputs, retention and safety;
(b) who is contractually liable for model behavior;
(c) whether each upstream commitment, such as "no training on inputs", is flowed down to you or remains between the vendor and the upstream provider only.

Claude is also told to flag any clause where one party disclaims responsibility for the other. One of the skill's examples is "Azure disclaims responsibility for OpenAI model outputs". The follow-up check is whether the counter-party's contract closes that gap.